**What to do when an AI fails at a job**

A failed result from an AI raises the question of which part of the job broke. Splitting the job into steps helps locate the fault. For every step, write down what it takes in, what it does, what it produces and how you would check it, and then tackle the steps singly. AI Fluency for Scientists, a beta course on Claude Academy, recommends this approach to troubleshooting.